**First tool loop on the Claude API: what goes in my message after Claude asks for tools?**

*I was going to write "Here's what I found:" and then attach the output.*

Drop that introduction from the front. When the assistant response contains `tool_use` blocks (Claude's requests to run your tools), your next user message must follow two rules. It needs one `tool_result` block for every `tool_use` block, and the `tool_result` blocks must come before any text.

Leaving a `tool_use` ID unanswered, or starting the message with anything other than a `tool_result`, gives this error:

```
tool_use ids were found without tool_result blocks immediately after
```

One exception concerns trailing text: if `stop_reason` was `tool_use` and a server tool call is still waiting to run, send only the `tool_result` blocks with nothing after them.